A developer of a sports-commentary service is happy with OkHttp but wants to alter how Claude API requests travel over it, beyond what she has configured so far. She is considering forking the whole Anthropic Java SDK.

A fork is unnecessary. She should first try the SDK's available network options, which come before replacing the default client. If they don't cover her need, the SDK supports a customized `OkHttpClient` in three steps:

1. Replace the `anthropic-java` dependency with `anthropic-java-core`, the artifact holding the core SDK logic.
2. Copy the `OkHttpClient` class from `anthropic-java-client-okhttp` into her own code and customize it.
3. Construct `AnthropicClientImpl` or `AnthropicClientAsyncImpl` using the customized client.

This works because `anthropic-java-core` exposes `AnthropicClient`, `AnthropicClientAsync` and their implementation classes, and these can work with any HTTP client, including her modified copy.